**Q: I build internal tooling for engineers, and sometimes for our strategy team too. Where does Anthropic see web search on its API fitting that kind of work?**

Two of the use cases in Anthropic's May 7, 2025 announcement of web search on the Anthropic API match those audiences. The first is developer tools: enabling Claude to reference the latest API documentation, GitHub releases, and technology updates. The second is productivity: building agents that incorporate the latest company reports, competitive intelligence, or industry research. Anthropic listed both as uses that benefit from real-time data and specialized knowledge, alongside financial services and legal research.